**We've built our agent against Anthropic's cloud sandbox. Do we need a second agent definition, with its own prompt and tool list, for a self-hosted one?**

One definition serves both. In Claude Managed Agents (beta), the model, the prompt, and the tools are properties of the agent. They are not configured on the environment, which sets where the tools and code run.

That makes the agent definition identical whether sessions use a cloud environment (Anthropic runs the sandbox, the isolated workspace for commands and files) or a self-hosted sandbox (you run it). To switch from cloud to self-hosted, keep the agent, create a `self_hosted` environment, and reference that environment's ID in new sessions and deployments.